**The cloud provider sessions at Code with Claude Tokyo were all English-language workshops, right?**

No. The agenda for Anthropic's Code with Claude event in Tokyo marked all three cloud partner sessions as presented in Japanese, and only two of them were workshops. AWS had a workshop titled "AI with Claude on AWS: From code to orchestration" at 13:30–14:15, with Kazuya Iwami. Microsoft's workshop, "Build AI agents using Claude in Microsoft Foundry", was set for 15:30–16:15 with Madoka Chiyoda and Nobu Tanahashi. Google Cloud's "Building with Claude on Google Cloud" was a breakout stage session rather than a workshop, scheduled for 16:05–16:35 with Ivan Nardini and Kaz Sato.